# Errata for an Aging Team Wiki on the Claude API

Four lines in a team wiki were written for earlier Claude models. Each is corrected below for Claude Fable 5.2, Claude Opus 5.6, Claude Sonnet 5.6 and Claude Haiku 5.5.

**Old line: "Always replace the short model name with the dated ID it points to."**
That pointer behavior describes aliases for models before the 4.6 generation. Beginning with 4.6, dateless IDs are pinned snapshots themselves, so `claude-opus-5-6` resolves to nothing further, and its Claude API alias is the same string.

**Old line: "Turn on thinking with `thinking.type` set to "enabled" and a `budget_tokens` value."**
This manual mode is called extended thinking. Claude Opus 4.6 and Claude Sonnet 4.6 treat it as deprecated, and models after them do not accept it. The latest models rely on adaptive thinking: the model picks how much to think, guided by the effort parameter. Fable 5.2, Opus 5.6 and Sonnet 5.6 keep it always on.

**Old line: "A million tokens is about 750,000 words."**
The estimate holds for models before Claude Opus 4.7, which introduced the current tokenizer. The 1M-token context window of the four latest models takes roughly 555k words, or 2.5M Unicode characters.

**Old line: "Use the batch beta header and any model can write 300k tokens."**
The `output-300k-2026-03-24` beta header raises output to as much as 300k tokens on the Message Batches API for nine named models: Claude Opus 4.6, Opus 4.7, Opus 4.8, Opus 5, Opus 5.5, Sonnet 4.6, Sonnet 5, Sonnet 5.5 and Haiku 5.5. Fable 5.2, Opus 5.6 and Sonnet 5.6 are not among them. On the synchronous Messages API, the four latest models each have a max output of 128K tokens.